**Creating a workbook with no Office app open**

In a managed-agent session with no open Office app, there is no live Excel workbook to drive. A spreadsheet can still be produced headless, that is, written straight to disk as a `.xlsx` file. The Month End Closer plugin in the Claude marketplace covers this situation with the skill called `xlsx-author`.